Searching Webex messages and spaces from Claude is reflected in two tool names, `webex-search-messages` and `webex-search-spaces`. A matching pair of get tools exists, `webex-get-message` and `webex-get-space`, along with two manage tools, `webex-manage-space` and `webex-manage-membership`. These message and space tools are included in the Webex Suite MCP, shown on the Webex for Claude listing in the Claude marketplace.